**Remove Federation Rule Workspace (Claude API, beta)**

Remove Federation Rule Workspace is an organization endpoint listed in the Claude API beta reference. It takes a workspace off a federation rule, with both identified in the path:

```
DELETE /v1/organizations/federation_rules/{federation_rule_id}/workspaces/{workspace_id}
```

The call requires an OAuth access token with the `org:admin` scope. That token can come from `ant auth login --scope org:admin` or from a workload identity federation rule. Admin API keys are not accepted.